DataGrail's plugin for Claude, which automates privacy operations tasks through agentic workflows, includes six tools whose names refer to integrations:

- `fetch_configured_integration_catalog`
- `fetch_integration_catalog`
- `fetch_integration_errors`
- `fetch_available_integrations`
- `fetch_my_integrations`
- `fetch_privacy_request_integration_stats`

All six begin with the prefix `fetch_`. They are part of the 24 tools named on DataGrail's listing in the Claude marketplace, where they account for a quarter of the total.